A mobile developer, Lucia, has Claude Code fixing a build in a background session that is still running. She wants to add an instruction and then watch the work in her terminal.

One shell command does both in Claude Code v2.1.285 or later:

```bash
claude --resume <session> "check the tests too"
```

For a running background session, `claude --resume` runs `claude attach` in the same terminal instead of loading the transcript. The prompt goes to the session first as its next turn, and Claude Code prints `Sent your prompt to the background session (<id>); opening it…` before attaching.

Adding `-p` changes nothing here. `claude -p --resume <session> "prompt"` typed at a terminal behaves the same way, so `-p` doesn't keep that run non-interactive. Prompts starting with `/` or `!` aren't sent, and neither is any prompt while the session waits on an answer to a question.